Wei maintains the Express server behind a note-taking app that runs inside Zoom. When the page first loads, he wants the server to know which user opened it and in which meeting, before any OAuth flow.

The header data access layer covers this, according to the Zoom Apps architecture guide in the Zoom plugin's zoom-apps-sdk skill. When Zoom loads the frontend, it sends an encrypted `X-Zoom-App-Context` HTTP header that provides user identity and meeting context. Reading it requires the app's client secret, whose SHA-256 hash serves as the AES-256-GCM decryption key. With a helper `decryptContext(header, clientSecret)` that performs that decryption, Wei's middleware does:

```javascript
const contextHeader = req.headers['x-zoom-app-context'];
if (contextHeader) {
  req.zoomContext = decryptContext(contextHeader, process.env.ZOOM_APP_CLIENT_SECRET);
}
```

The result includes `uid`, the Zoom user ID, and `mid`, the meeting ID if the user is in a meeting.